Verisk Underwriting Intelligence, a plugin in the Claude marketplace that brings select Verisk underwriting content into Claude for authorized customers, lists five tools. Their names are:

```
iso_losscost_activity_get
iso_losscost_experienceindex_get
iso_losscost_indications_get
iso_visualizer_skill_include
iso_premium_audit_advisory_get
```

Every name begins with `iso_`. Three of them share the longer prefix `iso_losscost_`. Four end in `_get`, and the remaining one, `iso_visualizer_skill_include`, ends in `_include`.